**I teach middle school and I'm slowly working through AI Fluency for K-12 Educators on Claude Academy. Before I open any AI tool, I've started sorting out which bits of my data work I'm comfortable passing along and which I want to keep. Does the course have a name for that?**

Yes, the course calls it Delegation. In AI Fluency for K-12 Educators, Delegation means deciding upfront what is worth handing to AI in the first place. Three choices go into it: the right task, the right tool and the right data. It also includes the opposite decision, about what stays with you as the educator. Your habit of separating the parts of data work that are safe to give to AI from the parts that must remain yours is a direct example.